The ad-manager skill in Anthropic's Small Business plugin returns to an ad set after it has run and compares the variants against minimum volumes kept in `diagnostics.md`: 1,000 impressions and 15 results per variant before naming a winner. Claude is then told to say what the winner taught, not only which one won. The skill's illustrative wording is: "the fear-of-July angle beat the price angle by 40%, so lead with consequence, not discount, in the next round."